A Mac, Windows or Linux machine with the Thuztra desktop app is what the backtesting workflow of the Thuztra plugin requires. The plugin, listed in the Claude marketplace for use with Claude Code, does not include that app. It is a skill only, so a Claude Code user who adds the Thuztra plugin still needs the desktop app for the workflow to run.